An engineering manager faces a backlog of unreviewed changes, stale documentation, an overdue migration and several feature requests. He wonders whether one kind of tool could cover work that varied without constant supervision. Anthropic's case study on Factory describes such a range for Factory's Droids, the company's AI-powered systems for software engineering. Droids handle code review and documentation, and they also take on end-to-end coding tasks such as refactors, migrations and feature requests. The case study explains how they work: Droids use AI to analyze codebases, make decisions and execute tasks with minimal human intervention. Each item on the manager's list falls into a category that the case study names.